A developer who wants Claude to use tools hosted on a remote Model Context Protocol server does not have to implement an MCP client first. The Messages API can reach such a server itself when the request describes the connection. Claude Platform calls this capability the MCP connector. It is in beta, and it applies to remote MCP servers reached straight from the Messages API.